**Q: All the testing in our Claude API latency search is done. What are the closing steps, and who picks what ships?**

Three steps close a measured search. Start by choosing two results: the best one that costs no more than today, and the best one within the cost limit per task. Next, take each change you kept and remove it once, which shows that change's share. Finally, re-run both results in a fresh pass, a new interleaved run over the same tasks with the current setup included as the baseline.

Report the numbers from that fresh pass, not those from the earlier stages in which the two results were selected. The decision then belongs to the user the search was run for, not to whoever ran the measurements.